A release manager started Claude Code with `claude --worktree review`, which put him on the new branch `worktree-review`. Midway, he switched that directory to a different branch, `hotfix-login`, and committed two fixes there. At exit he hesitates, unsure whether cleaning up will destroy the hotfix.

It will not. The directory is a git worktree, a separate checkout that Claude created with git. When you exit an interactive Claude Code session and the worktree is on a branch other than its own, with commits past the worktree's starting commit, Claude prompts you to keep or remove the worktree. Both answers preserve the other branch and its commits, so `hotfix-login` survives either way. Removing deletes the worktree directory and the worktree's own branch, the one Claude created with it, which here is `worktree-review`.